# Code review: a Python formatter for Compliance API settings updates

The function below summarizes entries from the `updates` array of a `ClaudeOrganizationSettingsUpdated` activity, as returned by the Claude Compliance API at `GET /v1/compliance/activities`.

```python
def describe(update):
    state = "on" if update["current_value"] else "off"
    return f'{update["type"]}: {state}'
```

**Comment 1: the value fields may be missing.** Each entry names its setting in `type`, but `previous_value` and `current_value` are optional and nullable. Indexing with brackets can raise an error, so use `.get()`.

**Comment 2: two Claude Desktop types are inverted.** For `claude_desktop_auto_updates_disabled`, true means "Auto-updates" (the app downloading and installing new versions on its own) is off. For `claude_desktop_local_mcp_servers_disabled`, true means "Allow local MCP servers" is off, so members may not add MCP servers that run on their computer. In both, false or null means the setting is on.

**Comment 3: the extensions option is a choice.** In `claude_desktop_extensions_blocked`, true means "Block all desktop extensions" is chosen, which blocks even allowlisted extensions. False or null means it is not chosen.

**Comment 4: one type holds a time.** The values of `artifact_listed_by_default_since` are date-time strings. Artifacts created before that time are not listed by default, and 1970-01-01T00:00:00Z covers all of them. Collapsing the string to "on" loses the cutoff.

```python
INVERTED = {
    "claude_desktop_auto_updates_disabled": "Auto-updates",
    "claude_desktop_local_mcp_servers_disabled": "Allow local MCP servers",
}

def describe(update):
    kind = update.get("type")
    value = update.get("current_value")
    if kind in INVERTED:
        return f'{INVERTED[kind]}: {"off" if value else "on"}'
    if kind == "claude_desktop_extensions_blocked":
        return f'Block all desktop extensions: {"chosen" if value else "not chosen"}'
    if kind == "artifact_listed_by_default_since":
        return f"Listed by default since: {value}"
    return f"{kind}: {value}"
```

The last line prints the raw value, so a null on another type stays visible.